**Setting the limit when listing batches**

*Go SDK, listing Claude Message Batches. How do I write the limit value in the params struct?*

Wrap the number in the `anthropic.Int` helper. The struct is `anthropic.MessageBatchListParams`, the field is `Limit`, and a limit of 20 is written `Limit: anthropic.Int(20)`. You pass the struct as the second argument to `ListAutoPaging`, the Claude Go SDK method that returns an auto-paging iterator over your batches:

```go
params := anthropic.MessageBatchListParams{Limit: anthropic.Int(20)}

iter := client.Messages.Batches.ListAutoPaging(ctx, params)
for iter.Next() {
    fmt.Println(iter.Current().ID)
}
if err := iter.Err(); err != nil {
    log.Fatal(err)
}
```

Building the params in a variable first, as above, is equivalent to writing the struct inline in the call.